**Q: Before I write any code, could someone walk me through what a Zoom RTMS bot actually does from start to finish?**

The partner-built Zoom plugin in Anthropic's anthropics/knowledge-work-plugins repository has an RTMS (Real-Time Media Streams) bot guide that breaks the work into six steps:

1. Trigger RTMS for the meeting.
2. Wait for the `meeting.rtms_started` webhook.
3. Connect the signaling WebSocket, using an HMAC handshake.
4. Connect the media WebSocket and subscribe to streams.
5. Process the media data.
6. Monitor the connection mid-stream.

Two separate WebSockets are involved, and Zoom supplies both URLs in the step 2 webhook. In the last step the bot watches for a WebSocket close and retries with exponential backoff, up to a set number of attempts.